**Audit readiness and its trigger words**

"SOC 2", "ISO 27001", and "GDPR" appear alongside "audit prep", "regulatory requirement", and the plain word "compliance" in a list of phrases meant to trigger one Claude plugin skill. The job behind those phrases is keeping track of compliance requirements and of how ready an organization is for an audit. Within the Operations plugin on the Claude marketplace, that job belongs to `compliance-tracking`.